**Questions and answers on the Knock plugin's skills**

*How many skills come with the Knock plugin for Claude, and what are they called?*

The plugin, listed in the Claude plugin marketplace on claude.com, includes seven. All of their names begin with `knock-`: `knock-setup`, `knock-cli`, `knock-migrate-to-knock`, `knock-in-app-ui`, `knock-lifecycle-opportunities`, `knock-product-messaging-strategy` and `knock-notification-best-practices`.

*Which skill helps a front-end developer whose Knock guide does not render in a React app?*

That is `knock-in-app-ui`. The skill gives guidance for implementing Knock in-app UI in a web app. Its focus is Knock guides in React, and it covers three activities: setup, rendering and debugging.

*Does `knock-in-app-ui` name a particular framework?*

React is the one its description names. The broader subject is in-app UI in a web app, and the stated focus within that subject is Knock guides in React.

*Which skill suits a team worried about wearing users out with messages?*

`knock-product-messaging-strategy` addresses this. Its purpose is to design a cross-channel product messaging system that drives activation, engagement and retention while controlling fatigue.

*Is the strategy skill only for planning something new?*

No. Planning lifecycle messaging is one of its uses, and auditing notification strategy is another.

*How do these two skills differ in scope?*

`knock-product-messaging-strategy` treats messaging as a system that runs across channels. `knock-in-app-ui` is narrower and concerns implementation, namely getting Knock's in-app UI working inside a web app.